`/ramp` and `/draft`, the onboarding and drafting commands of the legal-clinic plugin in Anthropic's claude-for-legal repository, depend on documents the professor uploads at setup. With no clinic handbook, `/ramp` covers the commands but not the clinic's specific procedures. With no local court rules, `/draft` uses state defaults for formatting. The plugin's cold-start-interview skill tells Claude to note whichever of these is missing once setup is written, so the professor knows to upload it later.